**Q: In the Step 3 summary of Anthropic's earnings-analysis skill, every beat or miss is just a percentage, isn't it?**

No, the unit in the Beat/(Miss) column depends on the metric. The template in the earnings-reviewer plugin's skill shows revenue, EBITDA and operating profit in both dollars and percent, gross margin in basis points (bps), and adjusted and GAAP earnings per share (EPS) in dollars per share with no percentage. These three rows from the template show each style:

```
                    Reported    Our Est    Consensus    Beat/(Miss)
Revenue             $X,XXX      $X,XXX     $X,XXX       $XX (X%)
Gross Margin        XX.X%       XX.X%      XX.X%        XXbps
EPS (Adjusted)      $X.XX       $X.XX      $X.XX        $X.XX
```

EBITDA and operating profit use the revenue format, `$XX (X%)`, and GAAP EPS uses `$X.XX` like adjusted EPS.